**When a customer's refreshes stay blocked**

Once a refresh token is unsafe to resend, Anthropic's Linked billing sample (Claude Platform OAuth, beta) refuses all further refreshes for that customer. The stored Python record explains the block:

```python
on_hold: bool = False  # True: the refresh token might have been used
hold_reason: str | None = None  # "lost" or "invalid_grant"
```

A failed save to your secret store triggers another write attempt, never another refresh, and the unsaved tokens are available in the error's `new_tokens`. The failure raised by `refresh_connection()` is `RefreshOnHoldError`, or `RefreshOnHoldException` in Java, PHP and C#.